**Q: We run Claude Code inside containers, and `host.name` in our OpenTelemetry data doesn't match the server underneath. Is that a bug? How do I get the real server's name?**

That's expected behavior. The `host.name` and `host.id` attributes, which Claude Code v2.1.326 or later adds when you set `OTEL_RESOURCE_INCLUDE_HOST=1`, identify the machine that Claude Code runs on. Inside a container, `host.name` is therefore the container's own host name.

To record the machine that hosts the container, declare its name yourself in the `OTEL_RESOURCE_ATTRIBUTES` environment variable. Keys declared there also reach metric datapoints by default. You may find `host.id` absent in containers too, since Claude Code leaves it out when the image has no machine ID to read.